**When did this cloud account first use Claude?**

The answer predicts how edited conversation history is treated on Amazon Bedrock and Google Cloud Vertex AI. Suppose requests go to Claude Sonnet 5.5, Claude Haiku 5.5, Claude Opus 5.5 or Claude Fable 5.1 and omit `prefix_mismatch_behavior`. A first use dated August 31, 2026 or later means a mismatched `thinking` block draws a 400. For an account or project that started before then, the error is possible but not assured. That date is the cutoff for the preserved-thinking 400 on those two platforms.